How a clinical trial will handle conflicts of interest, whether they are actual or only perceived, is something a protocol written from the anthropics/healthcare template must describe. The place for that description is 10.1.12 Conflict of Interest Policy, which sits under 10.1 Regulatory, Ethical, and Study Oversight Considerations in FDA-Clinical-Protocol-Template.md, an asset of Anthropic's clinical-trial-protocol skill.